**Do I really have to put a `key` on every control in my mod? I thought all of them required one.**

Not all of them. In a Claude Code mod, every `Input` and every `Select` needs a `key` prop, such as `key: 'size'`. A `Button` can go without one when it has a `label` prop or a single string child, and its key is then the `label` value or that string.

```javascript
// No key prop, so this button's key is 'Add one'
Button({ label: 'Add one', onPress: addOne })
```

The key is how a control gets identified. A test presses or types into a control by its key, so a test would reach the button above as `Add one`. Other mods identify controls by key as well.